Going beyond the Scale tier's Claude API limits means moving to the Custom tier, and the way in is to contact sales. Organizations on Claude Platform on AWS or Claude Models on Google Cloud (Anthropic managed) look for **Request higher limits** instead and use it if they see it. Both paths start at `platform.claude.com/spending/rate-limits`, the Rate limits page of the Claude Console, where current limits are also displayed.